`chatClient.send()`, `recordingClient.startCloudRecording()` and `transcriptionClient.startLiveTranscription()` are feature client calls in the Zoom Video SDK for Web. They send a chat message, start cloud recording and start live transcription, respectively. Each feature client is first obtained from the main client, and each call is awaited, as in the partner-built Zoom plugin's guide:

```javascript
const chatClient = client.getChatClient();
await chatClient.send('Hello!');

const recordingClient = client.getRecordingClient();
await recordingClient.startCloudRecording();

const transcriptionClient = client.getLiveTranscriptionClient();
await transcriptionClient.startLiveTranscription();
```